Priya builds software for a language school that teaches its group lessons over Zoom. Her teachers want the words to appear on a side screen while students are still speaking, not in a file an hour after class.

The AI Companion Integration guide in the partner-built Zoom plugin, kept in the GitHub repository anthropics/knowledge-work-plugins, directs live transcript streaming during meetings to the RTMS SDK. The guide lists RTMS as the method for real-time transcripts, while transcripts of recorded meetings come through the Cloud Recording REST API.

Two prerequisites come first. Priya needs RTMS access approval from Zoom, and she needs server infrastructure able to handle WebSocket connections. For the full RTMS documentation, the guide sends her to the plugin's `rtms` skill.